**How Claude Code reports a rejected MCP credential**

A remote MCP server can refuse a credential on a tool call in the middle of a Claude Code session. The message depends on how the credential was supplied.

The first kind of server is one you sign in to from Claude Code, a group that includes claude.ai connectors. When such a server rejects you, perhaps because the sign-in or token expired, you see `MCP server "<name>" needs you to sign in again (run /mcp to re-authenticate)`. Open `/mcp`, pick the server, and sign in from its menu.

The second kind gets its credential from a `headersHelper` script. Before reporting anything, Claude Code runs the helper again and retries the call once. If that fails, it prints:

```text
MCP server "<name>" rejected the credential from its headersHelper (check the helper and run /mcp to reconnect, or to authenticate if the server also uses OAuth)
```

Confirm that the helper returns something the server accepts, then reconnect from `/mcp`, which reruns the helper.

The third kind has a static `Authorization` header in its configuration and produces `MCP server "<name>" rejected the Authorization header in its config (update it, then run /mcp to reconnect)`. Change the value where the server is configured, then reconnect.

A Cowork session on your machine in the Claude Desktop app has no `/mcp`. There you check the helper, or update `Authorization` under `headers` in the server's configuration, and then start a new task or chat. Before v2.1.302 Cowork showed the `run /mcp to reconnect` endings anyway, and the same fix applies.